**Where an alts position's details come from in the /alts-brief skill**

The /alts-brief skill in Anthropic's Claude for Financial Advisors plugin prepares a meeting brief on a client's alternative investments ("alts"). Its instructions to Claude allow three origins for the content: a read of an alts platform (iCapital, Addepar or CAIS), a fund document, or the advisor. That rule covers every commitment, net asset value (NAV), capital call, distribution, fund name and metric. A guess, an earlier brief and general knowledge of the manager are all ruled out.

Each position is described by its fund or product name, its manager, its strategy (PE, private credit, real estate, hedge fund and so on) and its structure, meaning a drawdown commitment or an evergreen/interval fund. The amounts are commitment, called-to-date and NAV, each with its as-of date, along with the unfunded commitment that remains.

The platforms do not supply these details evenly. According to the skill, Addepar returns fund name, strategy and vintage, while iCapital may return none of them. Claude is then to take them from the advisor, an uploaded statement or a document in the firm's document store, and not to infer them.

Lockup and liquidity terms are the details least likely to sit in a platform field, since they usually live in the fund's own documents. They include the lockup end date, redemption windows or gates, and "committed capital, no redemption" for drawdown funds. Knowing a fund's structure is no license to fill them in, because the skill forbids assuming a standard lockup. If a read answered without the terms, the cell says "not available" and carries the platform's own words. If nothing has answered yet, or an error kept the terms from a read, the cell says "— pending [source]".